Claude Code contribution metrics, which track pull requests merged and code committed with and without Claude Code assistance, appear in the existing Claude Code analytics dashboard. That dashboard is accessible to workspace admins and owners. According to Anthropic's January 29, 2026 announcement, the metrics require no external tools or data pipelines.